**Our code never calls STS, and surely AWS accounts have federation on out of the box. Why would Claude Platform on AWS answer with "Outbound web identity federation is disabled for your account"?**

The STS call happens on the server side, and the default is the opposite of what you assumed. The Claude Platform on AWS gateway calls `sts:GetWebIdentityToken` to mint a JWT, which it forwards to Anthropic. That STS capability, called outbound web identity federation, is disabled by default on every AWS account. As long as it stays off, every request comes back with the message you saw, which is the most common setup error. Enable it once for the account:

```bash
aws iam enable-outbound-web-identity-federation
```